**We use a message thread for our agent. I need to swap out an async tool result that I already sent. How do I edit it?**

You can't edit it in that thread. On a message thread in the Claude API, a later request can't change an earlier message. Edit your own copy of the conversation, then replay the conversation in a new thread.

This comes up when you leave one of Claude's responses out, for example an empty one, and a new result arrives for an async tool call that already has a result in the last `user` message. A message allows one result per call, so the block may need replacing. Make that replacement in your copy and replay from it.